Claude Platform (Claude Console) organizations cannot set a plugin marketplace's default installation setting over the API, and neither can organizations that have HIPAA readiness enabled. Only a Claude Enterprise organization has access. This restriction belongs to the whole Plugins API of the Claude API, and so it applies to that API's endpoint for marketplace defaults, Update Plugin Marketplace, reached at `POST /v1/organizations/plugin_marketplaces/{marketplace_id}`.